**Passing a skill to a colleague without owner approval**

A Claude Team or Enterprise user who has built a skill and wants a particular colleague to have it doesn't need an owner's sign-off. As long as skill sharing is enabled for the organization, anyone can share, and the skill lands under "Shared with you" for the colleague. If the colleague doesn't want it, both disabling and deleting are available to them. This route is peer-to-peer sharing, which the **Skill sharing** toggle controls.